Agent selection is part of setting up risk detection, the feature that reviews sessions for risky behavior on a self-hosted Claude Managed Agents server. You pick which agents are reviewed. The recommended choice is all agents, because any agent you create afterward is then reviewed automatically. Note that some servers can't run risk detection, so confirm that it is available for yours.